Lucía, a QA lead, drafts an instruction for a long Claude Code run: "make the checkout code better." She sees two gaps. Nothing says when it is finished, and nothing protects the other test files from edits.

For `/goal`, the Claude Code command that keeps Claude working until a model confirms a completion condition, a condition that holds up across many turns usually has three parts:

* One measurable end state, such as a test result, a build exit code, a file count or an empty queue.
* A stated check for how Claude should prove it, such as "`npm test` exits 0" or "`git status` is clean".
* Constraints that matter, meaning anything that must not change on the way, such as "no other test file is modified".

Her rewrite includes all three:

```text
/goal the checkout tests pass, npm test exits 0, and no other test file is modified
```